A teacher who was never asked about specific learner needs is told, on the first delivery of documents, that UDL defaults were used and is invited to share more on multilingual learners, IEPs or 504 plans. Those defaults include sentence stems and a vocabulary glossary on all three tier sheets. Only when learner information was already supplied does Claude drop this and reflect it back, as in "the Below sheet builds in the sentence frames for your newcomer ELLs". Anthropic's `k12-lesson-differentiation` skill calls this the learner-variability statement and calls the unasked question the R8 question.